**Q: I assumed `outstanding` in the Wingspan plugin for Claude reports unpaid balances. Is that what it's for?**

No. The `outstanding` component is about onboarding requirements. You run it with the name of one requirement, and it lists the contractors who still have that requirement outstanding. Its description gives a W-9, a certificate of insurance and a background check as examples of such requirements. Running it with the W-9 requirement, for instance, lists the contractors whose W-9 is still outstanding. Money questions such as "how much is outstanding" belong to a different component of the Wingspan plugin, `checking-payments`.